Whenever a request to retire a project space fails, Lucas's script prints the HTTP status and nothing else, and he is left guessing at the cause. He has been considering matching on message text as a workaround.

For Archive Workspace in the Claude API (`POST /v1/organizations/workspaces/{workspace_id}/archive`), there is a field to read. The codes specific to this endpoint arrive in the response body as the value of `error.details.error_code`. Two are listed: `sandbox_egress_restricted` with HTTP status 403, and `storage_attached_during_archive` with HTTP status 409.

Lucas branches on `error.details.error_code` for those two values. He also keeps a fallback branch, because Archive Workspace, like any method of the Claude API, can return the general HTTP errors as well.